Qualified teachers for physics and computer science are hard for many schools to find, and tight budgets limit individual support at others, according to Anthropic's case study on RileyBot. Introducing children to AI in a way that teaches good habits is a responsibility, said Adam Webster, who designed that Claude-based K-12 learning assistant. He counts AI as part of the answer to these gaps, and he described the aim as filling huge gaps in education, not taking jobs.